The Subbly Ecommerce Toolkit plugin, which connects an AI assistant to the Subbly ecommerce platform, shows six included components on its Claude marketplace listing. Under the heading "What's included," they appear in this order: `subbly`, `subbly-cart-and-checkout`, `subbly-catalog`, `subbly-coupons`, `subbly-customers-and-orders` and `subbly-store-insights`. The first of them, `subbly`, is the starting point for any Subbly task, and each of the other five addresses a specific area of store work.